Chat search in the Claude apps lets a person prompt Claude to look through previous conversations and reference relevant details from them in a new chat. The feature is available on the paid plans, which are Pro, Max, Ultra, Team, and Enterprise, and it works on the web, in Claude Desktop, and in the Claude Mobile apps. One exception applies to Enterprise: when an organization uses customer-managed encryption keys, its members can't search past chats, because the conversation content is encrypted.